A rate of $2 for every million input tokens and $10 for every million output tokens is the standard price of Claude Sonnet 5. Anthropic had first offered those two figures as introductory pricing. Its Claude changelog entry dated August 10, 2026 made them the standard price and stated that the model "will stay at $2 per million input tokens and $10 per million output tokens."